**Hi! I generate labels, header names and usernames for Claude Tag credentials from our service catalog, and some get pretty long. Is one 255 check enough for all three?**

One check would let bad values through and block good ones, because each field has its own limit. In the Claude Tag API, `display_name` allows 255 characters, a header's `name` allows 128 bytes, and `username` must be 1–512 bytes.

Note the units: `display_name` is measured in characters and the other two in bytes. `display_name` also has to fit on one line, and it can't be blank or contain `sk-ant-`. When a value falls outside one of the three size limits, the response is `400` with no error code. The API is in beta and available to Claude Enterprise organizations only.